**There's a checkbox on the IP allowlist page about reaching settings from any address. Should I tick it, or does it defeat the purpose?**

Anthropic recommends selecting it. In the Claude Console it is labeled **Allow admins to access this settings page from any IP address**, and in claude.ai it is **Allow owners to access this settings page from any IP address**. With IP allowlisting (beta), admins and owners on unlisted networks are blocked too. The checkbox lets an admin, or an owner in claude.ai, repair the list from any location, with access limited to the allowlist settings.

The tradeoff is that someone who compromises an admin's or owner's session could edit the allowlist remotely.